Event inclusion verification in the Access Transparency transparency log (beta, Compliance API) starts by rebuilding the candidate leaves for a new Activity Feed event and hashing each. Walk the inclusion proof's audit path from each leaf hash, at the event's index, up to the root. One match with the checkpoint's root hash verifies the event; no match means the served event is not what the log committed. Should the proof response carry a checkpoint other than the one you hold, pass it through the origin, signature and consistency checks before verifying anything against it.